**Which key can delete a Plugin**

Before a script in a Claude Enterprise organization can permanently remove a Plugin through the Claude API, it needs the right credential. Two things are required of it for the Plugins API's Delete Plugin request, `DELETE /v1/organizations/plugins/{plugin_id}`. The key has to be an Admin API key, and that key has to have been given the scope named `write:plugins`.